**A hook event where `{}` is not enough**

Claude Agent SDK hook callbacks, the functions that run your code in response to agent events, normally return the empty object `{}` when they have no opinion. One event demands a specific value: its callback has to set `worktreePath` inside `hookSpecificOutput`, the event-specific part of the output. That event is `WorktreeCreate`, and an empty return leaves out what it requires.